`inference.credentials.assertion.url` (`CMA_INFERENCE__CREDENTIALS__ASSERTION__URL`) is the address of an HTTP callback that returns a signed assertion to a self-hosted Claude Managed Agents server. It is required when the server gets short-lived model gateway tokens through `inference.credentials.supplier: oauth_exchange`. The `inference.credentials.exchange.*` settings, which trade the assertion for a token, are optional as a group. If you omit them, the server sends the gateway what the callback returned.